**Finance asks why two requests with nearly the same history were billed differently on two Claude models. Could thinking blocks explain it?**

They could be part of it. With preserved thinking, what you pay for earlier thinking blocks depends on whether the model can use them. A usable block stays in context and is billed as input. A block that the new model can't read after a model switch is dropped for that request and isn't billed. Take a history containing Claude Fable 5.1's thinking blocks. Sent to Claude Fable 5.1, those blocks are read and charged as input. Sent to Claude Opus 5.5, which can't read them, they are dropped at no charge, and Opus 5.5 answers without that reasoning.